An online bike shop runs two Claude features: a repair chat that calls the Messages API and a catalog-cleanup agent on Managed Agents. The developer notices that the agent's history gets condensed without any setup, while the chat's history only grows.

Both products offer compaction, which replaces older context with a summary, but they turn it on differently. Managed Agents has it always on and compacts the session's conversation history to fit the context window. The Messages API makes you opt in: add a `compact_20260112` edit to `context_management.edits`. The feature is in beta on select models, and the chat's requests need the `compact-2026-01-12` header. In Python:

```python
client = anthropic.Anthropic()

response = client.beta.messages.create(
    betas=["compact-2026-01-12"],
    model="claude-sonnet-5-6",
    max_tokens=16000,
    messages=messages,
    context_management={"edits": [{"type": "compact_20260112"}]},
)
```

The catalog agent needs no such change.